**Forum thread: "What do I return when the file isn't there?"**

**Question.** My app gives `claude-opus-5-6` the text editor tool (`str_replace_based_edit_tool`, type `text_editor_20250728`) over the Messages API. A user typed "Can you fix my code?", and my handler received a `view` command for a path that isn't on disk. It threw an exception and the session ended. What should have happened?

**Accepted answer.** Your application runs this tool, so reporting failures to Claude is part of its work. When Claude attempts to view or modify a file that doesn't exist, reply with a `tool_result`, the block that answers a tool call, and flag it as an error:

```json
{
  "role": "user",
  "content": [
    {
      "type": "tool_result",
      "tool_use_id": "toolu_01A09q90qw90lq917835lq9",
      "content": "Error: File not found",
      "is_error": true
    }
  ]
}
```

Use the `id` from the `tool_use` block you received as the `tool_use_id`.

While you're in that handler, cover the remaining three common cases as well: a `str_replace` (exact text replacement) that matches multiple locations, a `str_replace` that matches nothing, and a permission problem. Each gets the same treatment as the missing file, namely an appropriate message in a `tool_result` marked `"is_error": true`.

**Second reply.** Look at the prompt too. "Can you fix my code?" names neither a file nor a problem. Being specific about what to examine or what to address helps Claude identify the right files and make appropriate changes. You could show users a sample request in the input box, for instance: "There's a syntax error in my primes.py file that prevents it from running. Can you fix it?"